A Go developer, Ahmed, is writing the program that approves or rejects outgoing requests for a sandboxed workload. He needs to know how to split the byte stream into messages and how large a read buffer could get.

His program is the decider for `srt-proxy`, the HTTP proxy of Anthropic Sandbox Runtime. In version 1 of the decider protocol, each message is a frame: a 4-byte big-endian length, then exactly that many bytes of one UTF-8 JSON object. The object's `t` field names the message.

```json
{ "t": "hello", "proto": 1 }
```

Every frame is at most 1 MiB, with one exception. A `body` frame carries up to 32 MiB of request body as base64 in a single frame, so it can reach 44,739,302 bytes (about 42.7 MiB). A reader capped at 1 MiB for all frames could not take it.